**Comparison: shortcuts and their replacements in the build-connector skill**

The build-connector skill, part of Anthropic's Small Business plugin in the knowledge-work-plugins repository, pairs each mistake Claude could make while connecting an owner's tools with a better practice. Three of those pairs are compared here.

| Shortcut | Why the skill rejects it | What Claude does instead |
|---|---|---|
| Return an empty result when a fetch fails | The connector has stopped working without saying so, and the owner believes output that is confidently wrong | Report that the data could not be fetched |
| Build write access with no gate because the owner asked for it | Unattended changes to the system of record can cause damage nobody notices for weeks | Gate every write with an approval that states the change |
| Build a screen-level workaround because it is more automatic than a weekly export | Driving a tool's web interface breaks any time the page changes, with no warning | Explain the fragility and ask for a CSV export once a week |

In all three cases the trouble begins without any signal to the owner. The first shortcut, which the skill calls silent failure, corrupts what the owner reads. The second lets records change unobserved, and the third leaves an automation that can stop after a page change.

The approval gate in the second row is a confirmation prompt that spells out the effect of a write before it happens. The skill's example is:

```
This would mark WO-4471 complete and set the close date to today.
Confirm?
```

Gating applies to every write regardless of what the owner requested, and the skill states that it is not a preference.